The Clear Street Studio connector for Claude relies on the user's existing Clear Street Studio login for sign-in, according to its marketplace listing. The listing says that Claude sees only the accounts and data that the user's Studio permissions allow. It adds: "Every request is checked against your entitlements by Clear Street's own services."